**A new rule made a team's other settings vanish**

Sofia added a small top-priority rule to keep the designers' idle sessions. The next day, the designers had lost settings from their usual team rule.

This follows from how a Claude apps gateway picks Claude Desktop settings. By default, it applies only the first policy that matches a user, and takes any setting that policy leaves out from the catch-all policy. The designers' team policy was therefore skipped. Sofia should copy any other settings they need into the session-keeping policy.

If she wants to keep every user's sessions instead, she sets `chatSessionRetentionDays`, `coworkSessionRetentionDays` (the earlier name of `taskSessionRetentionDays`, used on the gateway), and `codeSessionRetentionDays` to `3650` in the catch-all policy and keeps it last. She also sets them to `3650` in every other policy that sets any of the three.